# Worked example: mounting a private repository and rotating its token

Suppose an agent deployed through the Anthropic Terraform provider needs code from a private GitHub repository. In the `anthropic_beta_deployment` resource, the repository is described by `github_repository`, nested under `resources`. Angle brackets mark placeholders.

```terraform
github_repository = {
  url                            = "https://github.com/<owner>/<repo-name>"
  authorization_token_wo         = "<token>"
  authorization_token_wo_version = 1
  checkout                       = { branch = { name = "<branch>" } }
}
```

The `url` is the GitHub URL of the repository. No `mount_path` is set here, so the mount path in the container is the default, `/workspace/<repo-name>`.

Because the repository is private, `authorization_token_wo` is required; for a public repository it would be optional. It holds the GitHub authorization token used to clone the repository, and it is a sensitive, write-only string. Write-only arguments are never stored in Terraform state or shown in plan output, and setting one needs Terraform 1.11 or later.

The `checkout` attribute picks what to check out, through a nested `branch` or `commit`. This example names a branch in `branch.name`. Leaving `checkout` out would give the repository's default branch.

**When the token is replaced.** Terraform never stores `authorization_token_wo`, so it cannot tell that the value is different. The companion number `authorization_token_wo_version` signals the change. It may start at any number, and it should change whenever the token does:

```terraform
authorization_token_wo         = "<new-token>"
authorization_token_wo_version = 2
```

Moving the version from 1 to 2 sends the configured token to the API in place. The version number itself is not sent to the API.